**Q: The freee plugin for Claude only covers accounting, right?**

No, it reaches well past accounting. The English description in the freee plugin's Claude marketplace listing offers access to "freee's full product suite" and names five products: Accounting, HR, Invoicing, Sales and Project Management. The Japanese description in the same listing gives a longer list of products that can be connected to Claude: freee会計, 人事労務, 請求書, 工数管理, 販売, IT管理 and サイン. That Japanese list ends with など ("and others"), so it presents those seven as examples among freee's various products. Two of them, IT管理 (IT management) and サイン (Sign), appear only in the Japanese text and are absent from the five names given in English.